Priya drives a delivery route in Texas, has a Claude Max plan, and wants to try asking about her spending. She has four bank and card accounts and is unsure where to click or whether she has to add them all first.

The starting point for Personal Finance in Claude is the sidebar. Anthropic's instruction for the beta reads: "When you see Personal Finance in the sidebar, open it and connect one account." Priya waits until the entry appears, since the feature was announced on November 5, 2026 as starting to roll out that week to Pro, Max, and Ultra plans in the US. She then opens it and links a single account by signing in to her bank herself. From there she can ask about her money in her own words, and Claude answers from her balances and transactions.